Pre-registered 80% cost intervals supplied the solid finding in one prompt-cleanup experiment on a Claude app. These are predicted cost ranges recorded before the runs. Both cleanup cells landed above the ceilings of their intervals, so the prediction missed entirely. The raw comparison was weaker. The cells appeared to cost more than the incumbent configuration, but their costs fell inside the incumbent's identical-config spread, measured later across runs of the unchanged setup, which made "cost more" a matter of noise.